**Pointing implementers to a replacement that exists**

Farah is drafting a proposal to retire an older Model Context Protocol (MCP) message. Her migration advice tells implementers to switch to a newer message, which is still only an idea under discussion. She asks whether the old one can be retired first and the new one added in some later revision.

The MCP feature lifecycle policy rules out that order. When the migration path in a deprecation Specification Enhancement Proposal (SEP) names a replacement feature, the replacement must be Active in the revision in which the deprecation takes effect. Active means that it is part of the Current specification revision.

The replacement does not need a head start, because the replacement and the deprecation may land in the same revision. Farah can aim both changes at one revision, or hold the deprecation until the newer message is Active.